**The premise probe and the failure it guards against**

A premise probe runs one eval case after a hill-climbing round changes a config setting of a Claude-powered app, such as a model parameter. If the setting is invalid, the best result is a loud validation error on that case, which is cheap. The expensive result comes from a runner that masks the config error: it degrades the error into retries or into cases scored as zero, then works through the entire eval set anyway.